**Two hands-on tests of a Claude Desktop policy**

Running a Cowork task and finding no prompt text, model responses or tool inputs in the events at the organization's Cowork monitoring collector confirms that the Claude Desktop policy key `otlpContentCapture` is working. Signing in to Claude Desktop with an outside account and reaching the message "This account is not approved by your enterprise admin" confirms `forceLoginOrgUUID`. Both tests belong on a managed computer where the app was quit and reopened after the policy arrived.